The operations manager at an insurance broker rolled out a house-style skill and suspects it gets used in slide decks but ignored in spreadsheets and email. He wants numbers per Office app.

In the Claude API's Get Skill Usage response (`GET /v1/organizations/analytics/skills`), each row's `office_metrics` object covers Office Agent activity and has four sub-objects:

```json
"office_metrics": {
  "excel": { "distinct_session_skill_used_count": 0 },
  "outlook": { "distinct_session_skill_used_count": 0 },
  "powerpoint": { "distinct_session_skill_used_count": 0 },
  "word": { "distinct_session_skill_used_count": 0 }
}
```

Each count is the number of distinct sessions where the skill was explicitly activated; merely installed skills do not count. Counts are approximate (typical error under 2%) in date-range mode and null on aggregated rows where no distinct count can be computed. A Claude Enterprise plan and a `read:analytics` key are required.